Before switching laptops, a nurse educator named Priya saved a personal copy of her Claude data from her employer's organization. She had uploaded several training manuals to her chats and assumed the copy would double as a backup of them. She also hoped to find a teammate's conversations about the same course. Neither was in the file.

A member's personal export, possible once an Owner or Primary Owner turns on "Allow members to export their own data," has a defined scope. It covers the exporting user's own chats, so a colleague's conversations aren't in it. It also doesn't include the contents of uploaded files, so Priya should keep her original manuals elsewhere. Her teammate can run a separate export from Settings > Privacy in Claude on the web or Claude Desktop.